**Worked example: a past-date balance request in TRES Finance**

Suppose a user working in Claude Code with the TRES Finance plugin writes: "I need our balances as of the end of last quarter, and I want to generate the report by API." The plugin's tres-report-advisor skill guides Claude through the request.

**Picking the report.** The user wants historical balances and has said nothing about needing commit-based data, meaning data from a snapshot collected at that time. The skill's default for this situation is Asset Balances with Time Capsule. That option reconstructs balances without requiring a prior commit at the date, and in the backend it generates a `HISTORICAL_BALANCE` report type. The alternative, Archives (`ARCHIVED_BALANCES`), works only if an actual commit snapshot exists.

**Stating the recommendation.** The skill requires Claude to include the report's `exportType` every time, so that the user can reference it in the API or an automation setup.

**Generating it with the TRES MCP GraphQL API.**

1. A call to `availableReportTypes` confirms that the report exists and supplies its `exportType` and `entitiesType`.
2. The `entitiesType` selects the mutation. If it is `HISTORICAL_BALANCE`, `ASSETS` or `BALANCE`, the call is the `organizationBalance` export.
3. The `report` query is polled until `status=DONE`, and the `link` field is then used.

Other values lead elsewhere in step 2. `LEDGER` maps to the `transaction` export, which supports `timestamp_Gte` and `timestamp_Lte`, while `ACCOUNTS` and `GENERAL` map to the `internalAccount` export.